After copying a revenue graph from his spreadsheet, a banking analyst finds it landed on the slide very small, with the underlying numbers attached. The formatting standards in the Pitch Agent's pitch-deck skill, in Anthropic's anthropics/financial-services repository, list four steps for pasting charts from Excel. First, paste the chart only and leave out the data tables behind it. Second, resize the chart to fill the designated area so that it does not appear as a tiny thumbnail. Third, maintain the aspect ratio so the chart is not distorted. Fourth, verify readability: axis labels, legends and data labels must be legible. He pastes again without the data table, enlarges the chart in proportion, and reads every label before moving on.